**Passing a custom app's token to Claude Code Action**

For Claude to work on GitHub with your own app's token, the Claude Code Action step needs that token in its `github_token` input, together with the Anthropic API key:

```yaml
- uses: anthropics/claude-code-action@v1
  with:
    anthropic_api_key: ${{ secrets.ANTHROPIC_API_KEY }}
    github_token: ${{ steps.app-token.outputs.token }}
```

The expression points back to an earlier step whose `id` is `app-token`. That step comes first in the job and is given the two app secrets:

```yaml
- id: app-token
  uses: actions/create-github-app-token@v1
  with:
    app-id: ${{ secrets.APP_ID }}
    private-key: ${{ secrets.APP_PRIVATE_KEY }}
```

The action producing the token there is `actions/create-github-app-token@v1`.